Matching ports on both sides is what the Asana plugin for Claude Code requires of its OAuth callback. With the standard setup, the Asana app holds exactly `http://localhost:8080/callback` as its redirect URL while `claude mcp add` receives `--callback-port 8080`. Someone who picks another port has to register `http://localhost:<PORT>/callback` with that same number. The Asana plugin README gives this as the remedy for the `invalid_redirect_uri` error.